An energy company's platform team adds custom headers to model calls and ships traces to its monitoring system. A shared deployment template also sets a log exporter variable on every service. None of it looks connected to the agent upgrade, so nobody has listed it for review.

It should be listed. When moving self-hosted Claude Managed Agents from 0.18.0 to 0.20.0, any deployment with `inference.headers`, exported traces, or `OTEL_LOGS_EXPORTER` has to check its headers and telemetry. Three outcomes are possible if it doesn't: the server might not start, it might export its log, or its MCP and model calls might be rejected.

Do the review before the maintenance window and edit only the new release's files. Server settings such as `inference.headers` live under `server.config` in the server values file on Kubernetes, or in `compose.config.yaml` on Docker Compose.